**Q: We expect a lot of users once our connector is in Claude's directory. DCR works out of the box, so is there any reason not to stick with it?**

There is one: client sprawl. With Dynamic Client Registration (DCR), Claude registers a new OAuth client on every fresh connection. On a busy remote MCP server, that can leave very large numbers of registered clients on your authorization server.

If you expect high traffic from the directory, prefer a Client ID Metadata Document (CIMD, type `oauth_cimd`) or Anthropic-held client credentials (`oauth_anthropic_creds`). Both skip the registration call entirely. CIMD normally requires your metadata to advertise `"client_id_metadata_document_supported": true` and `"none"` in `token_endpoint_auth_methods_supported`. Anthropic-held credentials can't be used if your listing has a URL pattern.